**Starting a Zoom sign-in protected by PKCE**

To ask a user to authorize a Zoom app under PKCE (Proof Key for Code Exchange), three things happen in order. The app creates a random secret called the `code_verifier` along with its SHA256 hash, the `code_challenge`. It saves the verifier for the later token exchange. Finally it redirects the user with the parameters `response_type=code`, `client_id`, `redirect_uri`, `code_challenge` and `code_challenge_method=S256`. The destination of that redirect is Zoom's authorization endpoint, `https://zoom.us/oauth/authorize`, as the PKCE guide of the Zoom plugin in Anthropic's knowledge-work-plugins repository describes.

```javascript
authURL.searchParams.set('code_challenge', code_challenge);
authURL.searchParams.set('code_challenge_method', 'S256'); // SHA256
res.redirect(authURL.toString());
```